A founder building a writing tool worries that a competitor could copy his best prompts in an afternoon. He asks what, in an AI product, is hard to duplicate.

Alex Halliday, CEO of the content startup AirOps, gave his answer in Anthropic's case study. "Prompts are portable," he said. "Any team can copy a good prompt. The harness that governs how agents operate, the brand context they draw from, and the decision history they accumulate? That provides compounding value to customers."

On top of the Claude Agent SDK, AirOps built a governed environment for its agents. It controls five things: what the agent knows, how it plans, what it can act on via MCP, which brand and quality rules it follows, and how it coordinates with other agents and with humans.